Probes are one of Anthropic's safeguards for Claude in Chrome. Anthropic trains them to scan tool results, the outputs through which web content such as a page or an email reaches Claude, for potential prompt injections (hidden malicious instructions). When a probe detects a likely attack, Claude is warned to treat the content with suspicion and, if needed, to check with the user before taking an action. Anthropic first deployed the probes with Claude Opus 4.5 and has since expanded the types of attacks they cover.